**Where do I download the cache probe for Claude API prompt caching?**

You write it rather than download it. A cache probe is a scratch script made for your project's own stack, so a Python service gets a short Python script and a TypeScript service gets a TypeScript one. Its job is small: send one representative request twice, byte-identical, print `input_tokens`, `cache_creation_input_tokens`, `cache_read_input_tokens` and `output_tokens` for both responses, and exit non-zero if the second response shows zero `cache_read_input_tokens`. It is meant for projects with no usage history to read. Running it spends real tokens and may execute your project's tools, so aim it at a scratch environment when those tools change state.